A `converse_stream` loop in Python can display Claude's reply from Amazon Bedrock as it arrives and build the full text at the same time. It begins with an empty string, `text = ""`. For every event that has a `contentBlockDelta` key, it reads the chunk, prints it with `end=""` and appends it to `text`. Once the stream is exhausted, `text` holds the whole message. `response` below is what `converse_stream` returned.

```python
text = ""
for event in response["stream"]:
    if "contentBlockDelta" in event:
        chunk = event["contentBlockDelta"]["delta"]["text"]
        print(chunk, end="")
        text += chunk

print("\n\nTotal Message:\n" + text)
```